**"Users can't install the app"**

"Users can't install the app" happens when a Zoom app is not in Local Test or not published, says the Team Chat troubleshooting guide in the partner-built Zoom plugin (anthropics/knowledge-work-plugins). The remedy depends on the stage. For testing, go to Local Test → Generate Authorization URL and share that URL with the team. For production, submit the app for Zoom review and publish it.